`toolu_02` is the ID of the `wait` call in this async tools exchange on the Messages API, and `toolu_01` is the ID of the slow `run_tests` call before it. After `run_tests` was answered with `status: "running"`, `claude-opus-5-6` returns one assistant message with a text block and a `tool_use` block for `wait`, whose `input` is empty. Calling `wait` is one possible response: the model may instead call other tools or end its turn.

```json
{ "role": "assistant", "content": [
  { "type": "text", "text": "The tests are running." },
  { "type": "tool_use", "id": "toolu_02", "name": "wait", "input": {} }
] }
```